**Is there one Zoom scope for billing reports and invoice reports, or two?**

Two. The granular OAuth scopes reference in the partner-built Zoom plugin, part of the anthropics/knowledge-work-plugins repository, gives these endpoints separate permission strings in its Reports table. "Get billing reports" is listed with `report:read:billing`, whereas "Get billing invoice reports" is listed with `report:read:billing_invoice`. Both appear with an `:admin` suffix or a `:master` suffix, which makes four strings altogether:

```
report:read:billing:admin
report:read:billing:master
report:read:billing_invoice:admin
report:read:billing_invoice:master
```

The first pair belongs to the billing reports endpoint and the second pair to the billing invoice reports endpoint.